# Troubleshooting the claude-quickstarts docker-memory demo

The docker-memory demo in Anthropic's claude-quickstarts repository polls a self-hosted environment from your host and runs each managed-agent session in a Docker container. Four situations trace back to how it is built.

## The session stalls with `tool 'repl' not owned by this runner`

The agent is using a server-default toolset, which includes tools the container's worker does not own. The demo's agent avoids this by pinning the toolset that `worker.py` serves:

```yaml
tools: [{type: agent_toolset_20260401}]
```

## Only one session runs at a time

This is expected with one poller. Because the `ant` CLI stops a work item as soon as its `--on-work` script returns, `on-work.sh` has to remain attached to the container until it exits, and the poller serves that one session meanwhile. Start `./start.sh` again in another terminal or on another host for each concurrent session you want, and the environment's queue spreads sessions across the pollers.

## Sessions that share a filesystem overwrite each other's memories

A memory store mounts at a fixed path taken from its name, such as `/mnt/memory/user-preferences`, and the agent uses that exact path. Two sessions placed on one filesystem would read and overwrite the same directory. The demo keeps memories apart by starting a fresh container per session, which provides a separate mount that is clean even after a crash.

## Docker volumes named `shs-mem-ws-...` remain on the host

`/workspace` is the only thing that persists on the host, and it lives on a per-session volume named `shs-mem-ws-<session_id>`. Nothing removes these volumes automatically. Delete those belonging to dead sessions with `docker volume rm`.